A system administrator runs a file server with customized settings and worries that a hardening change will quietly reject requests that work today. The Claude Security plugin for Claude Code puts that decision with the user.

In Stage 1 (Default Attack Surface Reduction) of its attack-surface-analysis skill, a gate is a patch that puts unused code out of an attacker's reach. If a gate changes behavior for some non-default configuration, Claude is told to pause and ask the user before including it, and to deliver its patch with a `waiting-` name. A gate that refuses any input accepted today falls under this rule in three cases: a default install also uses the handler for that input, no option lets the input through again, or the target's own files name an older client that sent it.